A quote that is accurate before anyone commits to it is the stated aim of the pricing feature that Print.com offers inside Claude. Print.com says the figure returned is real-time and exact, and that it applies to the specific product configuration the user has chosen, whatever that configuration is. A print reseller pricing a job is one user Print.com BV has in mind for this feature of the Print.com connector for Claude.